**Infor M3 codes for order lines and purchase orders**

The Infor M3 status codes that the Claude for Manufacturing plugin relies on are listed in its ERP connector file, `shared/erp-connectors.md`. On order lines, `66` means delivered, `77` means invoiced and `90` means deleted. On purchase orders, `75` means put away and `85` means invoiced. Records with status `90` are deleted, and the plugin's skills leave them out of every count.